A `#REF!`, `#VALUE!` or `#DIV/0!` error in an Excel data pack fails a pre-delivery check, and so does a balance sheet on which Assets do not equal Liabilities + Equity. The workbook also falls short if a calculated value is hardcoded rather than produced by a formula, if subtotals and totals are unverified, or if a number cannot be traced to a document, URL or data server. These tests are the Data Accuracy items in the final delivery checklist of datapack-builder, a skill in the investment-banking plugin of Anthropic's financial-services GitHub repository.